**Up to five matches at 0.3 similarity or higher**

By default, schema retrieval in the Claude Cookbook's "Text to SQL with Claude" guide (published September 23, 2024) returns no more than 5 matches, and each must score at least 0.3. Scores are dot products computed with NumPy's `np.dot` between the query embedding and the stored embeddings, ranked in descending order. Fewer than 5 results come back when fewer entries reach the threshold. Every match is a Python dict holding `"metadata"` and `"similarity"`. The limits are the `k` and `similarity_threshold` parameters of the `search` method on the `VectorDB` class.

```python
vectordb = VectorDB()
results = vectordb.search("What is the average salary of employees in each department?")
for result in results:
    print(f"Similarity: {result['similarity']}, Metadata: {result['metadata']}")
```